Three study needs map to three flags. To see progress and find stuck cards that deserve verbal drilling, a student uses `--stats`. To look through a deck grouped by bucket, meaning each card's stage, the flag is `--review`. Actual practice happens under `--drill`: due and new cards get priority, the answer appears only after the student responds to the question, and the student's self-assessment changes the bucket and the next review date. All three are modes of the law-student flashcards skill in anthropics/claude-for-legal.